**Q: I came across a Zoom Plugin for Claude on GitHub. What is it for?**

The Zoom Plugin is a Claude plugin for planning, building, and debugging Zoom integrations. It is partner-built and sits in the `partner-built/zoom-plugin` directory of Anthropic's `knowledge-work-plugins` GitHub repository. According to its README, the plugin helps with four things: choosing the right Zoom surface, meaning the Zoom product or interface to build on; shaping an implementation; debugging failures; and routing the user into the right Zoom references without making them read the whole doc tree first. The directory is installed as a local Claude plugin, and its manifest is at `.claude-plugin/plugin.json`.